**Can the credential encryption key for self-hosted Claude Managed Agents be any passphrase I like? And do I need to create one if I used the Docker Compose install?**

It isn't a passphrase. `store.credentials_encryption_key` must be 32 random bytes encoded in base64. With `store.backend: postgres`, it encrypts the credentials stored in the database.

The Docker Compose install sets the key for you, and so does the Kubernetes install. Otherwise, supply it through `CMA_STORE__CREDENTIALS_ENCRYPTION_KEY`. The setting is environment only: if it appears in the YAML settings file, the server doesn't start. The server also doesn't start when the key is missing, unless `store.allow_unencrypted_credentials` is `true`. Losing or overwriting your only copy means losing the credentials that it encrypted.